Two kinds of customer are left out when you serve Claude with safety data kept in a bucket that you or your customer holds. A customer who needs to be eligible and isn't has their requests sent through a different workspace, one where the feature is off, since it applies to every request in a workspace that has it on. A customer of your customer, served Claude by them, can't receive the feature through you either. The feature is Enterprise Frontier Safeguards (EFS) for customer traffic, in beta.